Path B of the Common Room roi-attribution skill, a spot check of named opportunities, uses `list_action_logs` (per-contact workflow history) to test whether Common Room acted first. Claude tries one contact, and the step stops if the response is "Contact actions are not enabled". Otherwise it queries by `contactId` with `since` set to the created date minus the lookback. The sourced candidate is the earliest `succeeded` log before creation whose action matches the agreed `sourced_actions`. Logs cover workflow sends and segment changes but not research, at about 2 calls per contact.